Traditional ERPs were designed solely for humans, in the account given on Rillet's Claude Marketplace page. The alternative that page presents is a system whose design assumed from the start that both people and AI agents would be working together in it, with Continuous Close as its stated purpose. That agentic ERP is Rillet.